**Trusted certificates in Claude Code for VS Code**

On October 21, 2026, Claude Code 2.1.307 brought two parts of the VS Code extension in line with the CLI's filtering of trusted certificates: voice dictation, and the requests that the extension makes itself. For those extension requests, the release also added trust in an extra certificate file. The file is identified through the environment or through user settings, under the name `NODE_EXTRA_CA_CERTS`.